A final eval score is not enough to judge whether a subagent should stay, in Anthropic's view; the individual tasks whose results flipped deserve a look too. That check belongs to a with-and-without comparison run for each subagent in turn, after its prompts have been turned into skills and its API calls into MCP tools, and the outcome determines what is kept. Anthropic's October 22, 2026 guidance describes this one-at-a-time method as folding subagents into the main agent via skills and tools.